Searching, managing, and resolving customer issues from within Claude is the purpose of one of the integrations listed in the Claude Marketplace on claude.com. It gives Claude users direct access to a customer support platform and to the support issues held there. The platform is Pylon, and the marketplace entry carries the same name, along with an "Add to Claude" button.